**The "Always ask" effective ceiling on Claude Enterprise plans**

An effective ceiling of "Always ask" leaves a Custom-role member with two personal options for a connector tool: Needs approval and Blocked. The effective ceiling is the stricter of the organization-wide tool policy and the highest grant across the member's custom roles. It lands on "Always ask" when the policy is "Always allow" and the highest role grant is "Always ask." The reverse pairing gives the same result: a policy of "Always ask" with a role grant of "Always allow."